"Support operations dashboard" is scenario three on the High-Level Scenarios page in the Meeting SDK Electron skill of the Zoom plugin, a partner-built Claude plugin in Anthropic's `knowledge-work-plugins` repository. It describes a desktop app from which support agents join support sessions. The agents use the participants, chat and share modules for their assistance workflows, while automation of the waiting room and of host controls takes care of queue handling.